# Design note: a status page refreshed by a Claude Code scheduled task

**Goal.** Keep one status page current using a cloud scheduled task in Claude Code (research preview) whose runs use the Accept edits permission mode. Auto mode follows different rules.

**Starting point.** We publish the page as an artifact first and give the task that existing artifact.

**Trigger.** We chose a schedule over firing the task from our deploy script. In Accept edits mode, only runs started by the schedule or **Run now** can republish without asking. When an API or GitHub trigger starts the run, Claude either asks first or can't make the change.

**Constraints.** Unprompted republishing needs every one of these to hold:

- *Rights:* the task's user can edit the artifact, and it belongs to that user's organization. A publish carrying more than the page, such as supporting files, also requires ownership.
- *Sharing:* it isn't public, and if it is shared with specific people or the organization, viewers don't automatically see each new version.
- *The publish:* it doesn't force over a newer version and declares no runtime capabilities.
- *The existing page:* it holds no grant reaching beyond the page, such as connector calls.

**Testing.** **Run now** exercises the same rules as the schedule. It is limited to 30 per hour for each task, in one count shared with API fires and setting a one-off task to run again. Beyond that, the action fails until the limit resets, with no overage.

**If the page goes stale.** Open the run from the task's detail page to answer a permission prompt or see what Claude couldn't change.